**I assumed the Claude Cookbook's programmatic tool calling tutorial only turns on a beta once it reaches the PTC part, and that the comparison run uses plain `client.messages.create`. Right?**

No. The tutorial, published November 24, 2025, enables the `advanced-tool-use-2025-11-20` beta in its traditional tool calling baseline too. That baseline is the run in which each tool invocation makes a round trip through the model, as opposed to programmatic tool calling (PTC), where Claude writes code that calls tools in the code execution environment. In the Anthropic Python SDK, the tutorial switches the beta on by passing its name in a `betas` list to `client.beta.messages.create`:

```python
response = client.beta.messages.create(
    model="claude-sonnet-4-6",
    max_tokens=4000,
    tools=tools,
    messages=messages,
    betas=["advanced-tool-use-2025-11-20"],
)
```